Priya builds an internal assistant for her engineering team. A colleague pastes the address of a code review workflow into chat, and her client needs the details of that one workflow without paging through the server's whole catalog.

The Skills extension of the Model Context Protocol (MCP), identified as `io.modelcontextprotocol/skills`, handles this with `skills/get`. A skill is a directory holding a `SKILL.md` file and optional supporting files, and `skills/get` fetches its entry by URI. That URI can come from a user, from another skill, or from server instructions. Her client sends the request only after it has seen the server declare the extension.

```json
{
  "jsonrpc": "2.0",
  "id": 2,
  "method": "skills/get",
  "params": {
    "uri": "skill://code-review/SKILL.md"
  }
}
```

The example uses protocol revision `2026-07-28` or later. It leaves out `_meta` for brevity, but every real request must include the required request metadata.